A support team lead complains to Hana, who builds their internal assistant, that the template menu seems short: some of the canned reply templates on their Model Context Protocol (MCP) server never appear.

Hana should check for pagination. In MCP specification 2026-07-28, the `ListPromptsResult` returned for a `prompts/list` request can carry an optional string called `nextCursor`:

```json
"nextCursor": "next-page-cursor"
```

This value is a token that marks the pagination position after the last result returned. When it is present, more results may be available, so the prompts Hana received might be only one page of the list. Its presence says that more may exist, not that more certainly do. The token is also opaque, which means Hana's client should handle it as a plain position marker rather than parse it for a page number or an offset.